**I'm calling the rate limit list endpoints over plain HTTP. How does paging work, and do I even need it?**

The organization and workspace list endpoints of the Claude Rate Limits API both take optional `limit` and `page` query parameters, and both return a `next_page` field. `limit` can be anywhere from 1 to 1,000. Leave it out and you receive all remaining entries in one response, with `next_page` equal to `null`.

When `limit` truncates the list, `next_page` contains a cursor. Send that cursor as `page` on the following request, and repeat the same filters, such as `group_type`, that you used before. Write your client to loop on `next_page`, continuing while a cursor comes back, so that it collects every entry.